Having already scripted machine identities for a pet-sitting marketplace, a Python developer now has to handle trusted identity providers too and expects to learn a second set of calls.

Little is new. In Claude Platform's Admin API for Workload Identity Federation (WIF), the Python SDK gives service accounts (non-human identities) and federation issuers (registered OIDC providers) the same method pattern. `create(...)` takes keyword arguments, `list(limit=20)` returns a result to loop over with `for`, and `archive(...)` takes the ID as a positional string. The archived object carries `id` and `archived_at`. All of these calls need an `org:admin` OAuth token.

```python
client = anthropic.Anthropic()

account = client.organization.service_accounts.create(
    name="inference-worker", organization_role="developer"
)

for issuer in client.organization.federation.issuers.list(limit=20):
    print(f"{issuer.id}: {issuer.name}")

old = client.organization.federation.issuers.archive(
    "fdis_01ABCDEFabcdef0123456789XY"
)
print(old.id, old.archived_at)
```